**Event surface of Zoom Virtual Agent on the web**

The event surface for Zoom Virtual Agent on the web, meaning the list of events in the Zoom plugin's virtual-agent skill, has six entries. The Zoom plugin is a partner-built Claude plugin in anthropics/knowledge-work-plugins. The events are:

- `open`
- `close`
- `show`
- `hide`
- `engagement_started`
- `engagement_ended`

In the skill's web lifecycle, event listeners are registered at step three and removed during page teardown.